**How to retrieve Claude Tag transcripts with the Compliance API**

These steps apply to Claude Enterprise organizations, for which Anthropic's Compliance API returns transcripts of Claude Tag sessions started in Slack. The capability is in beta.

1. **Take the key that the organization already has.** The credential is the existing Compliance Access Key. No new key is needed for Claude Tag sessions.

2. **Check the scope.** The scope to use with that key is the following one:

   ```
   read:compliance_user_data
   ```

   With the key and this scope in place, there is nothing else to turn on.

3. **Call the remote session endpoints.** These are the Compliance API endpoints that return the Claude Tag transcripts. Their results include sessions on a self-hosted runner pool.

4. **Review any filter on the session list.** A session list can be narrowed with this filter:

   ```
   user_ids[]
   ```

   Ownership determines what the filter drops. A Claude Tag session started by a mention belongs to Claude's agent rather than to a person, so a list filtered by `user_ids[]` leaves such sessions out.

The fourth step changes how results should be read. When a list has been filtered by `user_ids[]`, the absence of mention-started sessions follows from who owns them. It does not show that no one mentioned Claude in Slack, and it does not point to a missing setting.